# Worked Example: A Long Afternoon with Claude Code 2.1.299

A developer is using version 2.1.299 of Claude Code, Anthropic's agentic coding tool, in the terminal.

She begins in agent view, where this release added `/effort` and `/fast` to set what new sessions start with. She types `/effort` with nothing after it, and a picker opens. A bare `/model` or `/fast` would open a picker there too.

Her local session is watching 14 published artifacts. That fits, because 2.1.299 lets a local session watch up to 25 at once. The earlier ceiling was 10.

By mid-afternoon her conversation has grown to 230K tokens, and she leaves for a meeting that lasts more than an hour. The conversation is over the 200K-token minimum for idle compaction, a terminal feature added in this release. After about 54 idle minutes, Claude Code compacts the conversation ahead of the expiry of its one-hour prompt cache. The message she sends on her return does not reprocess the whole conversation.

Had the conversation held only 150K tokens, it would have fallen below the minimum. She could change that threshold with `CLAUDE_CODE_IDLE_COMPACT_MIN_TOKENS`, or turn idle compaction off in settings.json:

```json
{
  "idleCompaction": false
}
```

The variable and the setting each require v2.1.290 or later.